Yesterday Claude was helping a magazine's layout team in their Slack channel. This morning editor Noor added a freelance illustrator on a guest account, and now every mention gets turned down, though nobody touched any settings.

The reply begins "Claude doesn't respond in channels that include guests." In Claude Tag, Claude's Slack integration, it appears when two conditions hold: the channel includes at least one Slack guest account, and **How should Claude work in channels with guests** is set to **Restrict** for the channel's scope, meaning the channel, workspace or Slack-wide settings that cover it. **Restrict** is the default, which explains why adding one guest was enough.

Noor can remove the guest or move to a channel with no guests. Alternatively, the setting can be changed to **Channel only** or to **Full access**, which only an organization Owner can choose. If the fix worked, a mention gets a reply.